Claude Desktop on AWS, Google Cloud, or Microsoft Foundry supports three checks that admins can complete before rollout. They can test every connector, confirm which Claude models their provider serves, and verify the connection. Anthropic listed these checks among the deployment controls in its June 22, 2026 announcement.